**`Terminating` pods of ended sessions**

`Terminating` is the status a sandbox pod shows while its code can still run, for up to 6 minutes on a `Ready` node. On Kubernetes deployments of self-hosted Claude Managed Agents, the dispatcher, which starts sandboxes, deletes a session's sandbox minutes after the session ends, so the usual stop commands find nothing. A second delete doesn't always shorten the wait, and `--force` merely hides the pod. Since `/workspace` can go with the pod, settle whether to copy the session's files before acting.